**Dialing reasoning up or down when it cannot be turned off**

An application routes easy questions and hard questions to Claude Sonnet 5.6 and wants the depth of thinking to match each kind. Capping thinking with a token budget gets a 400 from the Claude API on this model, and so does sending `{ type: "disabled" }`, because the model always thinks. Claude Opus 5.6 and Claude Opus 5.5 follow the same rules. The control that works in both directions is the effort level in `output_config.effort`:

```typescript
output_config: { effort: "low" }   // less thinking
output_config: { effort: "xhigh" } // more thinking
```